Anthropic's article "Build responsive web layouts" (October 10, 2025) showed example code that Claude.ai generated for a product landing page. It contained a viewport meta tag, a fixed header, and a mobile-first `.feature-grid`, meaning that the base styles give one column and media queries add columns as the screen widens. An excerpt follows:

```html
<meta name="viewport" content="width=device-width, initial-scale=1.0">
<style>
  .header {
    position: fixed;
    top: 0;
    width: 100%;
    z-index: 100;
  }

  .feature-grid {
    display: grid;
    grid-template-columns: 1fr;
  }

  /* Tablet and up: 2 columns */
  @media (min-width: 768px) {
    .feature-grid {
      grid-template-columns: repeat(2, 1fr);
    }
  }

  /* Desktop: 3 columns */
  @media (min-width: 1024px) {
    .feature-grid {
      grid-template-columns: repeat(3, 1fr);
    }
  }
</style>
```